A heating and cooling contractor finished a rooftop job, and the building manager insisted that more had been promised. The bid had described the work in a single vague line, so neither side could point to anything.

The proposal-builder skill in Anthropic's Small Business plugin sets a test for the "What we'll do" section, which holds the scope: write it so a stranger could tell whether the work was completed. That means specifics, namely quantities, equipment, locations, and sequence where it matters.

The skill illustrates the difference with a pair of sentences. "Upgrade the HVAC system" is not scope. "Replace five rooftop units with Carrier 48TC, reconnect existing ductwork and electrical, haul away old units" is. The second version names a count, a model, the reconnections and the haul-away, each of which an outsider could check.